**Decision guide: which model and effort level for a commerce agent?**

Anthropic's "A guide to the anatomy of effective commerce agents" (September 2, 2026) regards model size and the effort setting as one tradeoff, intelligence against latency and cost, and advises choosing both by measurement.

**What has to be fixed first?** Choose the quality metrics the business runs on (task completion, answer relevance, grounded accuracy), the eval score the agent must not fall below, and budgets for p50 and p99 latency and for cost.

**Where does the sweep begin?** A sweep runs the entire eval suite across every model and effort level under consideration. For merchant agents, whose tasks are analysis-heavy, the authors recommend starting at Opus. For consumer agents, where latency weighs more, they recommend starting at Sonnet. If production traffic exists, weight the results by the real query mix. Opus 5's lift on cart-driving tasks sometimes justifies the cost difference over Sonnet and sometimes does not.

**A candidate scored badly. Should it be dropped?** Not yet, because a prompt is tuned to a model. The guide says a smaller model usually needs instructions that the current model infers on its own, while a larger one follows to the letter instructions the smaller one was ignoring. A few rounds of iteration on each candidate's failing cases come first.

**Is the more intelligent configuration always slower?** The authors report that it sometimes wins on latency, most commonly at p90 and p99, since it plans tool calls better and needs fewer rounds on the most complex requests.

**How is cost compared?** Per completed task, not per model call. A cheaper model that takes more turns or fails more often is not cheaper.

**What if the results are close?** Choose intelligence, provided the cost fits per-task economics and latency. The guide's reason is that quality drives adoption and retention.